A QA tester files bugs all day, moves them between stages and leaves notes for developers. Before relying on Claude for that routine, she wants to see exactly which ticket-related actions are on offer.

The Atlassian connector in the Claude marketplace, Atlassian's Rovo MCP Server, lists six Jira tools:

```
getJiraIssue
createJiraIssue
editJiraIssue
transitionJiraIssue
addOrEditJiraIssueComment
searchJiraIssuesUsingJql
```

Going by the names, her routine maps onto them: creating an issue, fetching it, editing it, transitioning it, adding or editing a comment, and searching issues with JQL. Jira tools are part of the core set that Claude sees directly. None of the six is a delete tool; Jira delete and project-administration tools are off unless her organization admin enables them. Each action runs with her existing Atlassian permissions.